**Q: When caching a Zoom S2S token in Redis, why would I subtract 10 from the expiry?**

The subtraction is a safety buffer. The oauth skill in the partner-built Zoom plugin, part of Anthropic's knowledge-work-plugins repository, caches S2S (server-to-server) OAuth and Chatbot access tokens so that they leave the cache 10 seconds before they actually expire. The skill's stated reason is to prevent race conditions. The Redis call looks like this:

```javascript
await client.setex('zoom_access_token', expires_in - 10, access_token);
```

Here `expires_in` and `access_token` come from Zoom's token response, and `expires_in - 10` becomes the TTL (time to live) of the `zoom_access_token` key. Once the key is gone, the skill's code requests a new token.